The number and age of an advisor's saved portfolios decide what Claude asks before running portfolio analytics. One current match needs no question; Claude names it and carries on. No match means building a portfolio after the advisor agrees to the save. Multiple candidates, or one older than the review period, prompt a single question listing names and dates, worded to end like this: "…, save today's holdings to your [platform] library as "[name]" (I can't delete it afterwards, and picking this is your OK to save it), or leave the analytics out of this prep?" Anthropic's Claude for Financial Advisors plugin defines this in `/pre-meeting`.